For subagents to run a project's test suite with the client's stated backing, that wish has to be written where the server recognizes it. In Claude Managed Agents (beta) multiagent sessions using the `auto` tool permission, in which the server can deny a tool call itself, this means a `user.message` text or a `user.define_outcome` description sent on the primary thread. Anything else falls outside the client's intent. Other session text remains readable by the server and may still shift a decision, even in favor of letting a call through.